Kenji's cleanup script tries to clear out the Claude setup of an abandoned test channel in Slack, and the call fails with the code `slack_channel_enabled`.

The Claude Tag API (beta, Claude Enterprise plans) requires Claude to be off in a channel before the channel is removed, and this error means `enabled` must first be `false`. Kenji sends `{"settings": {"enabled": false}}` to `POST /slack_channels/{id}`, then runs the removal with the channel's `slch_` identifier in `CHANNEL_ID`:

```bash
curl -X DELETE \
  "https://api.anthropic.com/v1/organizations/claude_tag/slack_channels/$CHANNEL_ID" \
  -H "x-api-key: $ANTHROPIC_API_KEY" \
  -H "anthropic-version: 2026-10-21" \
  -H "anthropic-beta: experimental-claude-tag-2026-10-21"
```

Removal can't be undone. It deletes the channel's settings, bundle attachments, sessions, transcripts, memory, routines and artifacts in Claude Tag, and the channel returns to workspace settings that can turn Claude on again. The channel in Slack is unchanged.